**The verification step for my MCP tunnel wants a URL containing "your tunnel domain", but the Helm install never asked me for one. Where do I look it up?**

After a programmatic-access install of the Anthropic Helm chart for MCP tunnels (research preview on Claude Platform), the domain is available in two places. From the cluster, decode it out of the `mcp-tunnel` Secret:

```bash
kubectl -n mcp-tunnel get secret mcp-tunnel \
  -o jsonpath='{.data.tunnel-domain}' | base64 -d
```

In the Claude Console, open the MCP tunnels page at `platform.claude.com/workspaces/default/resources/mcp-tunnels`, use the sidebar's workspace picker to select the workspace that holds the tunnel, and open the tunnel's detail page. The verification URL then takes the form `https://<route>.<your-tunnel-domain>/<path>`.